**Estimating skill-refresh traffic on your endpoint**

Users who repeatedly open a skills list in the Claude Office add-in can send many requests per minute, since each opening calls unless a prior call is pending or skills are loading. Typing `/` mid-reply defers the request until Claude finishes. New chat and first messages are throttled to one per 30 seconds per open pane, measured from when that pane last read the skills. Only one is in flight per pane, dropped after 10 seconds without an answer; nothing else caps the rate. These are the user-triggered bootstrap calls of Claude for M365 on third-party platforms.